`MCP server has the same address` is a message after which `claude mcp add --web` continues. That Claude Code command adds a remote Model Context Protocol (MCP) server to your claude.ai account as a connector, and here a server in your Claude Code configuration shares the address. Interactive sessions keep using the server from the configuration. To use the claude.ai connector instead, remove that server or turn it off.